To use a customer-hosted MCP (Model Context Protocol) server from the anthropics/healthcare repository's `servers/` folder, a plugin would point to it through `command` in its `.mcp.json`, and the package would run with `npx` or `uvx`. This arrangement is the `modelcontextprotocol/servers` convention, which the folder's README sets as the rule for anything placed there. At present, by the README's own account, the folder is empty.